**`seen.add(event.id)` depends on `processed_at` (Managed Agents, Python)**

`seen.add(event.id)` registers an event as handled in the Python reference tool loop for Claude Managed Agents (beta), so a copy arriving through both the history and the live stream is skipped the second time. The line runs only for events whose `processed_at` is set. An event that is still queued stays out of the set, and the loop handles it again when the processed copy comes in. Python 3.11+ and `anthropic` 2.19.0+ are required.

```python
if event.id in seen:
    return
if event.processed_at:
    seen.add(event.id)
```